A multiplayer game server written in Rust needs flavor text for quests, and the studio wants the model calls to run through AWS. The Anthropic Rust SDK has a module for this, `anthropic::platforms::bedrock_mantle`, which targets Amazon Bedrock's `bedrock-mantle` endpoint, where Claude is served over the Messages API.

Add the crate with `cargo add anthropic --features bedrock`, along with `cargo add tokio --features macros,rt-multi-thread`. The client starts from `ClientBuilder::from_env()` and gets its region from `.region()`. `MessageCreateParams::new` takes three arguments in order: the model ID, the messages, and the token limit. Once the awaited call returns, `message.text()` gives the reply. Here it is with Claude Opus 5.5:

```rust
use anthropic::{
    platforms::bedrock_mantle,
    types::messages::{MessageCreateParams, MessageParam},
};

let client = bedrock_mantle::ClientBuilder::from_env()
    .region("us-east-1")
    .build()?;

let question = MessageParam::user("Hello, Claude");
let params = MessageCreateParams::new("anthropic.claude-opus-5-5", [question], 1024);
let message = client.messages().create(params).await?;
println!("{}", message.text());
```